**Q: I started a skill in Claude Code Desktop and it's taking ages. Can I push it aside? And as a skill author, can I prevent that?**

Both are possible. Claude Code 2.1.337 (December 4, 2026) added a "Run in background" option for a skill that is already running. The option arrived in Desktop, cloud and Remote Control sessions, with one exception: it was not offered on third-party providers.

To keep a skill in the conversation instead, its author sets `background: false` in the skill's frontmatter, the settings block at the top of the skill file:

```yaml
background: false
```

If you don't see "Run in background", check the session type, whether you use a third-party provider, and whether the skill has that line.